**Switching models does not leave the beta**

Suppose an agent loop on `claude-sonnet-5` has grown long, and its builder wants lower, steadier time to first token by no longer uploading the whole history each turn. She wonders whether `claude-fable-5-2` would give her a non-beta version of that capability. It would not. The Claude Platform feature that does this, message threads, has beta status on all of its supported models, those two included. Either way, her Messages API requests need the beta header `message-threads-2026-08-12`.